**Skill descriptions and skill selection in Claude Code**

A skill's description is what Claude matches against your task in Claude Code to decide whether that skill is relevant. Descriptions that are vague, or that overlap with one another, can lead Claude to load the wrong skill or to miss one that would help. Invoking a skill with `/<name>`, for example `/deploy`, tells Claude to use that specific skill.